Go programs get two return values from a Messages API call on Claude Platform, so `err` is checked before `message.Content` is printed. The prompt for Claude Opus 5.6 is nested: `anthropic.NewTextBlock` wraps the string, and `anthropic.NewUserMessage` wraps the block. This fragment of a `main` function assumes imports of `context`, `fmt`, `log` and the SDK.

```go
client := anthropic.NewClient()
params := anthropic.MessageNewParams{
	Model:     anthropic.ModelClaudeOpus5_6,
	MaxTokens: 1024,
	Messages:  []anthropic.MessageParam{anthropic.NewUserMessage(anthropic.NewTextBlock("Explain goroutines"))},
}
message, err := client.Messages.New(context.TODO(), params)
if err != nil {
	log.Fatal(err)
}
fmt.Println(message.Content)
```

The package is the Anthropic Go SDK, added by `go get github.com/anthropics/anthropic-sdk-go/v2`.